**Q: I came across something called the Harness MCP Server in the Claude plugin marketplace. Is that just for kicking off builds and deployments?**

Builds and deployments are part of it, but the coverage is wider. According to its listing in the Claude plugin marketplace, the Harness MCP Server connects AI agents to Harness for six areas: CI/CD (continuous integration and continuous delivery), code repositories, pull requests, services, environments, and feature flags. An agent connected through it therefore reaches the code side of Harness, meaning repositories and pull requests, along with services, environments and feature flags, in addition to CI/CD. The marketplace page carries an "Add to Claude" link for the plugin.